**One Compliance Access Key per organization, or one for everything?**

*We have a parent organization with several organizations linked beneath it. I was planning to create a separate key for each and loop over them in my reporting script. Is that necessary?*

You can skip that. In the Claude Compliance API, a Compliance Access Key that covers the parent organization returns data from every organization linked underneath it, so one key reaches the whole tree. Your script can call `GET /v1/compliance/organizations` with that key to see every organization it covers, then use the same key on per-organization endpoints such as `GET /v1/compliance/organizations/{org_uuid}/users`, provided the key carries the scope each endpoint requires.